**Matching tool results to tool requests**

Every tool request that Claude makes through the Claude API needs an answer, and each answer has to be tied to the right request. Matching IDs maintain that connection. The request, called a tool use block, has an `id`, and the answer, called a tool result block, repeats the same value. In Python, with the request held in `tool_request`, the value goes into the result's `tool_use_id` key:

```python
"tool_use_id": tool_request.id,
```